**I'm new to the Claude Agent SDK in TypeScript. Can someone show me a two-step conversation where the second prompt remembers the first?**

Use two separate `query()` calls. The first one starts a fresh session, which is the conversation history that the SDK writes to disk. The second sets `continue: true`, which resumes the most recent session in the current directory, so the agent keeps full context from the first call.

```typescript
import { query } from "@anthropic-ai/claude-agent-sdk";

try {
  for await (const message of query({
    prompt: "Analyze the auth module",
    options: { allowedTools: ["Read", "Glob", "Grep"] }
  })) {
    if (message.type === "result" && message.subtype === "success") {
      console.log(message.result);
    }
  }
} catch (error) {
  console.error(`Session ended with an error: ${error}`);
}

for await (const message of query({
  prompt: "Now refactor it to use JWT",
  options: {
    continue: true,
    allowedTools: ["Read", "Edit", "Write", "Glob", "Grep"]
  }
})) {
  if (message.type === "result" && message.subtype === "success") {
    console.log(message.result);
  }
}
```

The `try`/`catch` matters because a single-shot `query()` throws after yielding an error result.